A Python client for MCP (Model Context Protocol) sometimes needs a single prompt, meaning one server-defined set of user and assistant messages, with its values already filled in. The client supplies two things, the name of the prompt and an arguments dictionary typed `dict[str, str]`, and reads the finished messages from `result.messages`. The session method that does this work is `get_prompt`:

```python
async def get_prompt(self, prompt_name, args: dict[str, str]):
    result = await self.session().get_prompt(prompt_name, args)
    return result.messages
```